# Case study (illustrative): a release-notes agent outgrows bash

A small team builds an agent on the Claude API to keep its release notes current. The first version has a single bash tool for shell commands, which follows the usual advice: start with bash for breadth, and promote an action to a dedicated tool when the harness needs to gate, render, audit or parallelize it. The harness is the team's own code that handles the tool calls Claude emits.

Two needs appear within a few weeks.

**Shared files.** Writers edit the notes while the agent is working, so a file can change after Claude reads it and before Claude writes to it. The team wants such writes refused, and bash can't enforce that. They add a dedicated `edit` tool that rejects a write if the file changed since Claude's last read.

**Questions.** The agent sometimes needs to know which release a change belongs to. The team follows the pattern of Claude Code, where question-asking is a tool so that it can be drawn as a modal, list options, and keep the agent loop blocked until the user replies. They promote their own question step for the same reason, which is custom rendering.

Both fixes rest on the shape of the call:

| Route | What the harness receives |
| --- | --- |
| Bash | One opaque command string, identical in shape for all actions |
| Dedicated tool | An action-specific call with typed arguments |

Actions with no such need, such as reading the commit log, stay in bash.